**`BetaFileMetadata` as a return type**

`BetaFileMetadata` is the object type that the Claude API returns from its beta Get File Metadata endpoint, `GET /v1/files/{file_id}`. The object describes the file whose ID was supplied in the `file_id` path parameter. In the example 200 response, the returned JSON includes values such as `"filename": "document.pdf"`, `"mime_type": "application/pdf"` and `"type": "file"`.